Claude Code v2.1.198 changed how a background session wrapped up after isolating its work in a git worktree. When it finished, the session committed, pushed its own isolated branch, and opened a draft pull request instead of asking first. It never pushed `main` or `master`. Background sessions are full Claude Code conversations that run without a terminal attached, and they are managed from agent view, which is in research preview.